**Q: What kinds of events can an organization webhook endpoint in the Claude API subscribe to?**

The `enabled_events` array accepts seven event types in total. Three of them are `external_key.failed`, `external_key.recovered` and `external_storage.failed`. To choose the types an endpoint receives, send them to `POST /v1/organizations/webhooks/{webhook_endpoint_id}`:

```json
{"enabled_events": ["external_key.failed", "external_key.recovered", "external_storage.failed"]}
```

The array you send becomes the complete set, replacing whatever was there, while an empty array leaves the existing set alone. Organization webhook endpoints are in beta: include `anthropic-beta: webhooks-2026-10-07` on every request. Anthropic turns them on per organization, and organizations with HIPAA readiness enabled can't use them.